A medical director disagrees with a draft recommendation and decides to turn a request down. While waiting for the letter, she asks whether it will tell the recipient that the decision can be challenged, or whether she must add that herself.

In the Prior Authorization Review skill, part of Anthropic's anthropics/healthcare GitHub repository, the Decision & Notification subskill covers this. It calls appeal rights legally required and tells Claude always to include them in denials. Its hint reads "Legally required appeal rights: Always include in denials", and forgetting appeal rights in a denial is listed among the common mistakes to avoid.

Her case arises through an override: in default mode the skill recommends APPROVE or PEND only, but a reviewer can choose DENY and give a reason. The resulting letter is still an AI-assisted draft, so she should confirm the appeal rights are present during her review.